"Build Agents with the Claude Platform on Google Cloud" is the title of a webinar that Anthropic and Google Cloud scheduled for November 17, 2026, from 10:00 to 11:00 AM PT. The announced program had three parts: an agent put together step-by-step, a look at how setup and governance work inside an attendee's Google Cloud project, and live answers to questions in the chat. Three featured speakers were named: Roy Arsan of Applied AI at Anthropic, along with Ivan Nardini and Esra Duygun of Google Cloud.